**How to Find and Read a Past MCP Decision**

Every decision in the Model Context Protocol (MCP) project is documented publicly under SEP-994, the communication framework created on 2025-07-17. A SEP is one of the project's numbered design documents. These steps help a contributor trace why something was decided.

**1. Classify the decision and look in the matching place.**

| Kind of decision | Where it is documented |
| - | - |
| Technical | GitHub Issues and SEPs |
| Governance | GitHub Issues and SEPs |
| Specification change | Changelog on the MCP website |
| Process change | Community documentation |

**2. Read the record with five questions in mind.** Each question matches one element that decision documentation includes.

- Who decided? The record names the decision makers.
- What prompted it? Look for the background context and motivation.
- What else was possible? The options considered are listed.
- Why did this approach win? The rationale for the chosen approach explains it.
- How is it carried out? The implementation steps describe that.

**3. Know why the record exists.** The documentation requirement is there so that decisions are preserved and discoverable. It is one of four principles through which SEP-994 balances openness with practicality. The other three shape what a search will turn up: conversation is public by default, to maximize transparency and community participation; it is private when necessary, to protect security and personal matters; and it is separated by channel, which keeps discussions organized and searchable.